The maintainer of an open-source writing assistant gets the same complaint from users on different clouds: long drafts end abruptly. She'd like one settings toggle that turns on continuation everywhere.

Resumable Messages supply the continuation, pausing a long response and resuming it in a later request with a resumption token. The feature is in beta (header `resumption-2026-10-08`) for the Messages API on Amazon Bedrock, Amazon Bedrock (bedrock-runtime), Claude Platform on AWS and Microsoft Foundry (hosted on Azure). Each platform has its own model list, so her toggle should check the platform and the model together. Claude Sonnet 5.6, for example, is listed on Claude Platform on AWS but on neither Bedrock offering. The toggle also needs two Bedrock rules: AWS GovCloud is excluded on both offerings, and bedrock-runtime supports InvokeModel but not Converse.